Forms, data extraction and repetitive steps are kinds of browser work that Claude can take on, Anthropic wrote on November 20, 2025, in an article describing Claude as a thinking partner that is not confined to one place. The product that puts Claude in the browser to handle the forms, extract the data and automate those steps is Claude in Chrome.